`webinar:read:list_absentees` is the granular OAuth scope for Zoom's Get webinar absentees endpoint, and `webinar:read:list_past_instances` is the one for List past webinar instances, according to the granular-scopes reference in the Zoom plugin from Anthropic's knowledge-work-plugins repository. Both appear in a base form and in two suffixed forms, giving strings such as `webinar:read:list_absentees:admin` and `webinar:read:list_past_instances:master`.